**Big picture: what happens between a user's question and Claude's answer when tools are involved?**

*I've read bits of code but can't see the overall sequence for the Claude API.*

The multi-turn workflow has five steps:

1. Send the user's message to Claude along with the tools available to it.
2. Receive Claude's response, which may contain text, tool requests or both.
3. Run every tool that Claude requested and build a result block holding each output.
4. Return those result blocks to Claude as a user message.
5. Repeat the exchange until Claude gives a final answer.

Steps 2 through 4 can occur several times for one question. The cycle ends when a response arrives with no tool requests in it.